**Q: We're on a Team plan, so I figured my coworkers can automatically see the animations I make with Claude Motion. Right?**

That's not the case. An animation you make with Claude Motion starts out private to you, the person who created it. When you want others to see it, open the animation and click "Share." Your animations are saved in the **Artifacts** tab, so that is the place to find one you made earlier. If what you need is a downloaded file, click "Export" and choose MP4. Claude Motion is in beta on both Team and Enterprise plans, and animations begin private on either one.